**The step that comes before enabling local machines**

Kwame is the Owner of an organization that manages its own encryption keys for Claude. His statisticians want analyses to run on their laptops and on a department server, and he is drafting the rollout checklist. His organization keeps **Chat and Cowork unified** off.

The checklist has to begin with Cowork. When an organization with customer-managed encryption keys (CMEK) keeps **Chat and Cowork unified** off, or has zero data retention for Claude Code, it sets up Claude Science in Cowork first. Either condition is enough to require this.

After that, Kwame turns on **Members' computers** in **Organization settings > Claude Science**. For SSH, he leaves **SSH** on and turns on **Desktop** in **Organization settings > Claude Code**. Running code on these machines isn't possible if the key covers only some workspaces.